**Backend data retention for Claude Team and Enterprise plans**

Anthropic's backend systems retain data from Claude Team and Enterprise plans. This retention exists in addition to the conversation history, meaning the prompts and conversations that the product maintains for users to see. The terms for backend retention are described separately in the Anthropic Privacy Center. Deleting a chat removes it from a user's visible history in the product.